**I'm adding "feel free to hand subtasks to helper agents" to our coding tool's prompt. What should I expect?**

Expect Claude Fable 5.2 to take you up on it. In an agentic coding product whose prompts invite delegation, the model delegates readily to subagents, the helper agents that take on parts of a task. That has a cost side, because subagents can account for a large part of what a session costs.

No single delegation rate applies. How much Claude Fable 5.2 hands off depends on your harness, meaning the code and prompts around the model, and on the tasks you give it. Check session costs in your own product after you add that line.